A self-taught data engineer has a free weekend and a folder of course files open. She wonders how much material there is, whether she can skip to the topics that look interesting, and which file to open first.

The README of the Bedrock Edition of Anthropic's Prompt Engineering Interactive Tutorial answers all three questions. The course has 9 chapters, and every chapter pairs a lesson with a set of exercises. An appendix of even more advanced methods follows them. The README says learners are intended to work through the course in chapter order, and the starting point is `01_Basic Prompt Structure`.

The structure is designed to give learners many chances to practice writing and troubleshooting prompts themselves. She begins at `01_Basic Prompt Structure`, does its exercises, continues through the ninth chapter, and leaves the appendix for last.